**We're a Claude Console org. I have a service account key scoped to our staging workspace. Good enough to manage the IP allowlist by API?**

Not with that scope. For the Admin API's IP allowlist endpoints (beta), a personal key or service account key works for reading only if it isn't scoped to a workspace and its linked account has the admin role. Your staging key fails the first condition. Two other credentials can also read the list in a Claude Console organization: an access token with the `org:admin` scope, and a Console Admin API key. If "manage" includes changing the ranges, plan on an access token, because that is the credential to use for replacing the list. Keep keys for read jobs such as audits.